The update that sets `efs_edc_20261119` to `null` takes the zero data retention (ZDR) eligibility mark off an end customer's Claude API user profile. It changes the profile's `policy_attestations` but doesn't stop that customer's requests from going out with ZDR. For that reason it comes second. Step one is to stop sending the customer's requests with ZDR. Step two is the update, sent to `POST /v1/user_profiles/{id}` with the `platform-efs-attestation-2026-11-05` beta and this value for `policy_attestations`:

```json
{"efs_edc_20261119": null}
```